Selected features and scopes on a Zoom app need a second look after one particular edit. According to the Team Chat setup guide in the Zoom plugin of Anthropic's knowledge-work-plugins repository, a developer who switches an app from User-managed to Admin-managed, or the reverse, should reconfirm those selections. The reason is that the available features and scopes are affected by that Basic Info setting, the app management type.